Identity provider sign-in (`inferenceIdpOidc`) in Claude Desktop on 3P with Amazon Bedrock serves organizations that run an authenticating proxy in front of Amazon Bedrock. At first launch the app shows a sign-in page, and the user signs in at the organization's identity provider. When the token expires, the app renews it silently. It prompts the user again if the renewal fails.